**Questions and Answers on Default Effort in Claude Code**

These answers draw on "Choosing a Claude model and effort level in Claude Code," written by Lydia Hallie of the Claude Code team and dated July 7, 2026.

*What is the effort level?*
It is a setting that scales how hard and how long Claude works. Hallie summarizes the two main settings this way: the model is roughly how capable, and effort is roughly how thorough. In her analogy Sonnet is a really good generalist, Opus is the expert and Fable is a specialist who has seen problems almost no one else has, while effort decides how much time any of them gives the task. None is universally better, and most real tasks need some capability and some thoroughness.

*Which level suits most tasks?*
Anthropic recommends the model's default. At that level Claude scales its token usage according to what most people would want to spend on a task.

*When is an override justified?*
It is justified when the user's domain or type of work creates a strong preference for thoroughness or for speed. Hallie suggests setting it as a general preference instead of deciding task by task.

*Has Anthropic compared defaults across models?*
Yes. After the launch of Claude Opus 4.8, Anthropic said its testing showed that Opus 4.8 on its default effort setting gives better results for about the same number of tokens as Claude Opus 4.7 on its default setting for the same task.

*Should a bad result prompt an immediate increase in effort?*
No. Hallie says to examine the context first: a vague prompt, missing tool connections or missing skills may be the cause. Someone raising effort on a task that shouldn't need it will often find the fix upstream, in the context, in `CLAUDE.md` or in how the task is scoped.